The voice sharing card in Claude for iOS and Android sometimes appears after a conversation, once a user on a Free, Pro, Max, or Ultra plan has opted in to sharing voice data with Anthropic. It asks whether to share that conversation's audio recording and voice chat data. "Allow" shares it, and "No thanks" deletes it. The first time the user taps "Allow," they pick a mode: "Always allow" shares eligible conversations automatically, while "Ask each time" keeps the decision to one conversation at a time.